# The five statuses of a dream in the Claude Dreams API

A dream is an asynchronous job in the Claude API that reads a memory store and the transcripts of past sessions, then writes a reorganized version of that memory store. The Dreams API is in beta, so requests send `dreaming-2026-04-21` in the `anthropic-beta` header. It is also a research preview, which means request and response shapes can change without the deprecation period that stable endpoints get.

Because the work happens in the background, every dream carries a `status` field. Its value is always one of `pending`, `running`, `completed`, `failed`, or `canceled`.

**Before the work starts.** A newly created dream is `pending`. It is waiting to begin and has not yet read the memory store or the sessions. At this stage `outputs`, the array that names the memory store holding the result, is empty, and each token count in `usage` is zero.

**During the work.** The status `running` means that the dream is reading its inputs and writing its result. The counts in `usage` update throughout this phase, so two looks at the same running dream can show different numbers. The `outputs` array remains empty for a short time after `running` begins.

**After the work.** A `completed` dream has finished, and its output memory store now contains the whole result. No other status gives that guarantee, and a store that appears in `outputs` while the dream is still `running` doesn't yet hold everything.

The two remaining values describe dreams that stopped early: `failed` after an error and `canceled` after a cancel request. Along with `completed`, they are final. Once a dream has one of these three values its status never changes again, so a client polls until it sees one of them.